**Choosing a new memory store or an in-place update for a dream**

Support for dreaming and for MCP (Model Context Protocol) Tunnels entered the Anthropic Python SDK on 2026-07-16, in version 0.117.0. About four weeks later, creating a dream gained a choice between modifying the input memory store in place and producing a new store. That choice arrived in version 0.122.0 (2026-08-13) under the name `output_behavior`.